`BetaSpendLimitIncreaseRequest` is the object that the Claude API returns from Deny Spend Limit Increase Request, an endpoint in the beta organization API. Its `type` is always `"spend_limit_increase_request"`. The object also holds `id`, `actor` (who submitted the increase request) and `created_at`, a date-time string. The remaining fields are `period`, `resolution`, `resolved_at`, `resolved_by`, `spend_summary` and `status`.